On his first week at a trading firm, a junior developer asked why the team couldn't write one piece of software to talk to every market. Anthropic's case study on Optiver explains the obstacle as that firm meets it. Before Optiver can trade on an exchange, its systems have to connect to that exchange, and each exchange has its own version of the protocols that carry orders and prices. Every connection therefore needs a session-management component. That component is the software responsible for four jobs: login, heartbeats, message sequencing and error recovery. Optiver provides liquidity across more than 100 exchanges, and building these exchange connections is one of the jobs its teams now do with Claude Code.